Mei's staging server listens on port 8443. She allowed its hostname for Claude's sessions, and the rule still does not cover requests to that port. The reason is the default of `match.ports` in Create Bundle Domain, the beta Claude API endpoint that adds a network rule (a Bundle Domain) to a Claude Tag Bundle. When an allow leaves the field out, the value becomes `[443]`. A block without the field gets null, meaning all ports.

Mei cannot borrow the block's behavior by sending null, since an allow may not have null ports. She names each port number she needs:

```json
{
  "action": {"type": "allow"},
  "match": {
    "hosts": ["example.com"],
    "ports": [443, 8443]
  }
}
```

If she later wants to refuse a host on all its ports, a block with no `ports` field does that.